**What installer types does Claude Desktop come in for Mac?**

Two formats are available for Claude Desktop for macOS:

- `.pkg` is the standard macOS installer package.
- `.dmg` is a drag-and-drop installation.

If you are choosing for an organization, the `.pkg` is the format recommended for enterprise use. It is also the file that administrators on Team or Enterprise plans upload to a mobile device management (MDM) solution such as Jamf, Kandji or Microsoft Intune when they deploy Claude Desktop centrally.